To reproduce a bug, a freelancer copies a transcript from a client's board-game rules assistant and replays it under a personal, unlinked account. Both runs use Claude Fable 5.2 and the messages are identical, yet the earlier reasoning is not used.

Preserved thinking ties these blocks to their origin. `thinking` blocks from Claude Fable 5.2 and Claude Mythos 5.2 work only in the account that produced them or one linked to it. Sent from any other account, a block is dropped. The Claude API and, where offered, Google Cloud Vertex AI report this with reason `organization_binding_mismatch`, which appears in `input_transformations` when the beta header is on.

The reason describes routing between accounts, so it does not point to a history edit. A faithful reproduction needs the client's account or one linked to it.